**Managed Agents** -> **Sessions** is the Console sidebar path to the session viewer, which lets Developers and Admins debug a Claude Managed Agents session without writing code. No other roles can use it. The viewer presents a list of sessions showing ID, name, status, agent, tokens in/out and cost. You can search that list by ID, and you can filter it by status or by created.